**Which Java class tells Managed Agents about a repository?**

Mounting GitHub code in a beta Claude Managed Agents session calls for an object that carries an address, a mount location and a token. Java developers build that object by chaining `.url(...)`, `.mountPath(...)` and `.authorizationToken(...)` on `BetaManagedAgentsGitHubRepositoryResourceParams.builder()`. The import comes from the sessions models package of the Anthropic Java SDK:

```java
import com.anthropic.models.beta.sessions.BetaManagedAgentsGitHubRepositoryResourceParams;
```

Once built, the object can go to `.addResource(...)` on `SessionCreateParams.builder()`, which makes the repository a resource of the new session.